**Q: I noticed `channel_principals` is commented out in the Claude Tag gateway sample's config. My guess is that authorizing by Slack channel works but is weaker than checking the subject. Is that correct?**

Yes. The Claude Tag custom gateway sample (anthropics/claude-tag-wif-gateway-sample) shows, commented out under `channel_principals`, a mapping keyed on the token's `slack_channel_id` claim. It is possible because a custom endpoint verifies the full token itself and can therefore authorize on any claim.

A channel mapping checks neither the agent nor the organization, though, which makes it the weakest option. The sample's README says to prefer the subject checks: exact agent subjects pinned under `principals`, or at minimum your organization's subject prefix under `organization_principals`.